**Decommissioning one MCP tunnel host out of several. Order of operations?**

For a Claude Enterprise MCP tunnel served by several installs of the tunnel stack (clusters or hosts), remove one install in this sequence:

1. Find out which installs share the certificate authority (CA).
2. Move the CA, if you are removing a Docker Compose first host and keeping added hosts that use its certificate.
3. Test an install that will remain.
4. Stop the departing install.
5. Revoke its tokens.
6. Revoke its CA, provided nothing else uses it.
7. Delete its credentials.

The checks come before anything is stopped or revoked. Revoking a CA makes requests fail immediately on any install still using it, so step 6 depends on what you recorded in step 1.